Should she rebuild anything? A developer at a bicycle manufacturer has a re-upload script half written. During an outage of the company's encryption key, her Claude plugin list lost its names, two uploads were rejected, and one delete was refused.

For a Claude Enterprise organization using the Plugins API, one action fixes all three symptoms: restoring the customer-managed encryption key. That clears:

- the `null` values in `display_name`, `description`, `manifest_version`, `release_notes`, and `components`
- the `400` errors `cmek_key_disabled` and `cmek_key_network_blocked` on archive downloads, creates, version creates, and served-version changes
- the blocked deletes of plugins in the library marketplace, which needed the key to withdraw their skills from claude.ai

She drops the re-upload script. With the key back, she calls `GET /v1/organizations/plugins` to confirm the names have returned. She then resends the two rejected uploads and the delete, since the refused plugin was never removed.